If an environment blocks the `source.zoom.us` CDN, a web app cannot fetch the Zoom Video SDK from it. Provided that doing so is permitted and that versions can be kept in sync with the targeted SDK, the script can be mirrored and served by the app itself:

```bash
curl "https://source.zoom.us/videosdk/zoom-video-2.3.12.min.js" -o public/js/zoom-video-sdk.min.js
```

```html
<script src="js/zoom-video-sdk.min.js"></script>
```

The Zoom plugin's Video SDK web troubleshooting guide calls this approach a permitted fallback copy.